**I've been reading about the LILT plugin for Claude and I'm a bit lost. My assumption is that it's a separate translation app and I'd have to copy text back and forth between it and Claude. Is that how it works?**

That isn't how LILT describes it. According to LILT's listing in the Claude marketplace, the plugin integrates translation capabilities directly into your Claude instance, so the work happens in the place you already use. LILT calls those capabilities "high-quality, guaranteed," and says the plugin brings "your brand's unique context where you already work." Both the quality guarantee and the brand-context benefit are LILT's own claims about its plugin. You add it from the listing page, and LILT says you then submit content for translation with a simple prompt.